A research software engineer named Kofi maintains analysis code for an astronomy lab. His work touches the lab's repositories, a storage bucket of telescope data, and a few internal domains. He asks a simple question: how does auto mode in Claude Code learn that he trusts these places?

The answer is the `autoMode.environment` entries. Auto mode has a classifier, and these entries tell that classifier which repos, buckets, and domains the user trusts. The lab's repositories, its bucket, and its domains match those three kinds, so they are what Kofi's entries would describe.

He does not have to compose the entries himself. Anthropic's Claude changelog explains that the `/auto-mode-setup` command, a guided setup, reads the project and recent sessions in it and drafts them. Once Kofi accepts the draft, Claude Code writes it to `~/.claude/settings.json`.